# How MCP Apps Delivers a User Interface: Predeclared Resources

MCP Apps is the Model Context Protocol extension defined in SEP-1865 (created 2025-11-21). It lets an MCP server supply an interactive user interface to a host, the application that displays it. SEP-1865 has Final status and is kept as a historical record of the accepted design, so later protocol changes appear in the current specification and its changelog instead.

One question the authors had to settle was how the UI should travel from server to host. They chose to model it as a predeclared resource: the server declares the UI ahead of time under the `ui://` URI scheme, and a tool points to that resource through its metadata.

Three benefits follow from declaring the UI in advance. A host can prefetch the template before the tool runs, which improves performance. The presentation (the template) stays separate from the data (the tool results), which makes caching easier. And the UI resource is available for security review. The proposal lists this last point again among its security mitigations: because templates are predeclared, a host can inspect the HTML content before it renders anything.

Two other designs were weighed and deferred:

- **Embedded resources.** This was MCP-UI's approach when the SEP was written, in which the UI resource is returned inside the tool result. It is more convenient for people building servers, but it left gaps in performance optimization and made the UI review process harder.
- **Resource links.** Here the resources are still predeclared, but the tool result carries links to them. The authors deferred this option because of gaps in performance optimization.

In the accepted design, the connection between a tool and its UI lives in the tool's metadata.